The PayPal MCP server in the Claude marketplace (MCP stands for Model Context Protocol) lists six tools across orders, refunds and transactions:

- Orders: `create_order`, `get_order`, `pay_order`
- Refunds: `create_refund`, `get_refund`
- Transactions: `list_transaction`

Orders and refunds each have a create tool and a get tool, and the transaction tool's name uses the singular form.